# How to find a past invoice for a Claude Pro, Max, or Ultra plan

**First, check where you subscribed.** If you signed up through Claude for iOS or Claude for Android, Anthropic does not issue your invoices. Apple's App Store or Google Play charges you directly, so look for your receipts in your app store account. The two methods below are for plans purchased on the web.

**Method 1: search your email.** Anthropic sends the invoice automatically after every charge, and it goes to your billing email address. Open that mailbox and search for this subject line:

> Your receipt from Anthropic

**Method 2: open it from your Claude account.**

1. Go to **Settings > Billing**, at claude.ai/settings/billing.
2. Find the **Invoices** section on that page.
3. Click "View" beside the invoice you need.

Any invoice can be opened this way, which helps when the email is hard to locate.

**If the invoice you find has outdated details.** An issued invoice is final: Anthropic cannot edit it, correct it, or issue it again. What you can change is every invoice that comes after it. Update your billing details in **Settings > Billing**, and the new information shows up starting with your next invoice.